**What does the variance-commentary skill in Anthropic's financial-services repo actually do?**

It writes flux commentary, meaning explanations of why account balances moved, for every P&L and balance-sheet line over threshold. The skill belongs to the month-end-closer agent plugin in Anthropic's GitHub repository anthropics/financial-services. Each line is compared two ways: the current period against the prior period, and the current period against budget. The driver of each movement is explained from underlying activity. Its intended uses are the month-end close package and management reporting. According to the repository's README, the agents there draft analyst work product for review by a qualified professional, do not post to a ledger, and stage every output for human sign-off.